# Review: a team cheat sheet for Claude Tag commands

A teammate drafted this cheat sheet for using Claude Tag commands, the `!` words sent directly after `@Claude`:

```text
1. Stuck session:      @Claude !restart please
2. Silence a channel:  @Claude !mute        (top level)
3. Channel settings:   @Claude !configure   (in your DM with Claude)
4. Reset a channel:    @Claude !restart     (top level, any channel)
5. Partners in the shared channel: use @Claude !status
```

**Line 1.** Remove "please". `!restart` has to stand alone, like `!help`, `!configure`, `!status`, `!mute`, and `!unmute`. With a word attached, Claude reads the message as an ordinary prompt.

**Line 2.** No channel-level mute exists. At the top level, `!mute` only gets a hint that muting works per thread. To stop unprompted replies throughout a channel, set **How Claude participates** to **Only when @-mentioned**.

**Line 3.** The location is wrong. DMs have no per-channel settings, so `!configure` there returns a link to the Claude Tag admin settings (https://claude.ai/admin-settings/claude-tag). Send it in the channel you want to configure.

**Line 4.** "Any channel" overstates it. A top-level `!restart` replaces the channel's own session, the one Claude works from outside threads, and the fresh session continues from where the old one left off. Only some channels have such a session. In the others nothing restarts, and Claude says so in a note visible only to the sender.

**Line 5.** The shared channel is a Slack Connect channel, meaning it is shared with another company. `!status` doesn't work there for anyone. The working commands are `!help`, `!mute`, `!unmute`, `!restart`, and `!fast`, and people from the other company can use only `!help`.